Bus ridership analysis at a city transit agency runs through a Claude agent on Claude Opus 4.6. Comparing twelve routes in parallel is a good use of helper agents. Cleaning one spreadsheet step by step is not, yet the agent delegates that too. The developer tried capping the number of helpers in code, which also throttled the route comparisons.

A prompt instruction separates the two cases better. Claude Opus 4.6 has a strong tendency to use subagents, meaning specialized agents that it delegates work to, and Anthropic offers this sample prompt for excessive use:

```text
Use subagents when tasks can run in parallel, require isolated context, or involve
independent workstreams that don't need to share state. For simple tasks, sequential
operations, single-file edits, or tasks where you need to maintain context across steps,
work directly rather than delegating.
```

Under this wording, the twelve routes count as independent workstreams, while the spreadsheet cleanup is sequential work for the main agent.